`inference.provider` affects whether risk detection, the feature of self-hosted Claude Managed Agents that flags risky agent sessions, can complete a check. The inference provider can be the Claude API, Amazon Bedrock, Claude Models on Google Cloud (Google managed), or Microsoft Foundry. The value `gateway` is a trap: the **Risk detection** page appears in that case, but every check fails immediately.